**If more than one restriction on Claude Tag Bundle changes fits our organization, which error do we get?**

The first match wins. In the Claude Tag API (beta, Claude Enterprise organizations only), the order is:

1. Has a restricted compliance configuration, such as zero data retention
2. Uses a customer-managed encryption key (CMEK)
3. Is approved for CMEK, or Anthropic cannot rule out such a key
4. Stores its data outside the US
5. Is not enabled to run Claude's sessions in the cloud

For example, an organization that is approved for CMEK and also stores data outside the US gets `400` with `cmek_not_ruled_out` when adding, not `503`. One error can therefore hide a later restriction. Ask your Anthropic account team what your organization can change.